A museum audio guide pulls exhibit details from three tool servers. Two have plain labels, `exhibits` and `floor-map`. The third is called `café.menu`, with an accent and a dot. Ahead of a move from Claude Opus 4.8 to Claude Opus 5.6, the developer starts guessing at a regular expression to predict whether that label will pass.

Guessing is unnecessary. With the MCP connector, which attaches MCP servers to a Messages API request by name, Claude Opus 5.6 rejects some server names. Short names of ASCII letters, digits, hyphens, and underscores are safe, which clears `exhibits` and `floor-map`. For anything else, the way to check is a test request to `claude-opus-5-6` that uses the name.

Should the test with `café.menu` fail, the 400 error gives the naming rules, and the developer can pick a new label that follows them.